Priya is adding a panel to her tutoring company's Windows meeting app where students ask questions about what was said in class. She wonders whether Zoom supplies any notice text that belongs next to it, and how to fetch it.

The feature is AI Companion Query, the AI Q&A in the Zoom Meeting SDK for Windows. The partner-built Zoom plugin in Anthropic's knowledge-work-plugins repository shows the check on `IMeetingAICompanionQueryHelper`. `IsAICompanionQueryLegalNoticeAvailable` writes its answer into a bool out-parameter. Only when that bool is true does the app read the two strings, both `const zchar_t*`, and display the legal notice to the user.

```cpp
bool isAvailable = false;
queryHelper->IsAICompanionQueryLegalNoticeAvailable(isAvailable);
if (isAvailable) {
    const zchar_t* prompt = queryHelper->GetAICompanionQueryLegalNoticesPrompt();
    const zchar_t* explained = queryHelper->GetAICompanionQueryLegalNoticesExplained();
    // Display legal notice to user
}
```